At a furniture retailer, the assembly-instructions chatbot and an experimental room-styling assistant share the same API setup, and the developers tell them apart with prefixes in key names. The organization admin wants a proper dividing line.

A Claude Platform workspace gives each project its own members, keys and limits while billing stays centralized. An organization admin creates one in the Claude Console:

1. Go to the Workspaces page, `platform.claude.com/settings/workspaces`, where workspaces are created and managed.
2. Click **Create workspace**, which opens `platform.claude.com/settings/workspaces/new`.
3. Type a name, such as "Room styling", and pick a color that makes the workspace easy to identify visually.
4. Click **Create workspace** to finalize it.

Only organization admins can do this. Developers on the styling team then need an admin to add them to the new workspace.